**Normal mode and auto mode compared: the QuickDesign plan summary**

The skill in the QuickDesign plugin (anthropics/claude-plugins-community) requires Claude to present a plan summary before any paid image or video generation. It calls this step Gate 1. How the gate behaves depends on whether Claude Code is running in auto mode.

| | Normal mode | Auto mode |
|---|---|---|
| Plan summary | Emitted first | Emitted first, in full, as text before the bash call |
| Wait for "go" | Yes, unless waived in the original request | No |
| Generation starts | After the user agrees | Immediately, in the same turn |
| How the user corrects the plan | Asks for a tweak before the job | Kills the background task |

A user can waive the wait by writing `--yes`, `proceed`, `auto`, `--no-confirm` or something similar in the original request. That waiver and auto mode are the only two cases in which Claude may skip the explicit wait.

Auto mode's instruction is to "minimize interruptions, prefer action over planning". The QuickDesign skill reads that as a rule for low-cost reversible work such as file edits, research and planning. Paid-generation gates are not bypassed, and the skill takes precedence on actions that cost money. The gate therefore still fires and merely stops blocking: the user reads the plan while the job runs, roughly 1-3 minutes for a segment from the Seedance video model.

Three shortcuts remain forbidden in auto mode. Claude may not surface the plan after the bash call has started, since the user could not step in before the spend. It may not drop the plan because "the brief was clear enough". It may not compress the script. The skill calls a UGC (user-generated-content style) video without a script a guaranteed regression, so when the user gave no quoted speech, Claude drafts a script and includes it in the plan.